Searching the knowledge base from Claude is done with `search_knowledge`, and looking up departments or users is done with `list_departments`, `find_users` and `get_user_profile`. Together these four tools make up the knowledge-search and directory-lookup part of the Risotto plugin, which is available through the Claude marketplace.